# Questions and answers on paths, launch settings and metadata in MCPB v0.4 manifests

MCPB bundles a local stdio MCP server with its runtime. These answers follow the manifest reference of the `build-mcpb` skill in the `mcp-server-dev` plugin.

**Which field describes how the server is launched?**
That is `mcp_config` in the `server` block: `command` is the executable, `args` is the argv array and `env` holds environment variables. The neighbouring `entry_point`, a relative path to the main file, is informational. `type` is one of `"node"`, `"python"` or `"binary"`.

**How does the launch command find files inside the bundle?**
It uses `${__dirname}`, which becomes the absolute path of the unpacked bundle directory:

```json
"mcp_config": {
  "command": "node",
  "args": ["${__dirname}/server/index.js"]
}
```

**Where in `server` is substitution available?**
It applies only to `mcp_config.args` and `mcp_config.env`. Besides `${__dirname}`, those two places accept `${HOME}` for the user's home directory and `${user_config.<key>}` for a value entered at install time.

**How should a user supply a path on their own machine?**
The skill recommends a `user_config` field of type `directory` or `file` in preference to free text, citing UX and validation. These types render native OS pickers.

**Where do images and links go?**
They go in optional top-level fields. `icon` or `icons` gives paths to icon files in the bundle, and `screenshots` is an array of image paths. `homepage`, `repository`, `documentation`, `support` and `privacy_policies` take URLs.

**What other metadata is optional?**
`display_name` is a human-friendly name that falls back to `name`. `long_description` is Markdown for the detail page, `license` is an SPDX identifier, `keywords` is a string array for search, and `localization` contains i18n bundles. The `user_config` and `compatibility` blocks are optional as well.